Grant money for a public library's reading-recommendation kiosk arrives in one lump, and the developer is asked to spend it on Claude usage up front and to say when charges will land.

On Claude Platform on AWS and Claude in Microsoft Foundry, paying ahead isn't an option. Both are paid in arrears only (postpaid, meaning after the usage occurs), and neither has prepaid credits. Anthropic meters usage to the marketplace hourly in Claude Consumption Units (CCUs), an invoicing unit fixed at $0.01 USD, and invoices are monthly.

The library should therefore hold the funds and pay each monthly invoice from them. Its plan also needs to treat tax separately. Metering is pre-tax, so CCU quantities don't include it: AWS Marketplace handles tax for Claude Platform on AWS, and Azure Marketplace handles tax for Claude in Microsoft Foundry.